**Q: I'm fairly new to this. We have one giant application on our own servers, and people keep talking about splitting it up. What would that get us?**

Anthropic's Code Modernization Playbook calls that change architecture transformation: moving from monolithic, on-prem structures, like your single large application, to microservices and cloud-native patterns that provide flexibility and resilience.

The playbook's main argument is independence. Once the system is made of separate components, each can be scaled and deployed on its own, so a team can update customer-facing features without putting core transaction processing at risk. Development teams can also work autonomously, without the coordination overhead that monolithic systems require. According to the playbook, this speeds up delivery and reduces the risk of conflicting changes.